Insurance clients of DXC Technology can connect to its orchestration layer without a custom setup, because that layer is API-driven and linked to the solution portfolio DXC already offers. Building it had taken about a year of work on the Claude Platform as of Anthropic's case study on the company, and Claude operates in each of its layers. DXC calls this platform Assure.